An organizational development lead has seen new tools stall because scientists doubted them, and research rarely talks to manufacturing. She wonders how to put a score on the human side of AI readiness.

Anthropic's Enterprise AI Transformation Guide for Life Sciences covers it in two dimensions of its self-assessment, the Life Sciences AI Adoption Index.

Change management scores 1–2 when initiatives stall due to scientific skepticism or IT friction. It scores 3–4 for mixed adoption, with scientists using AI tools inconsistently, and 5–6 for proven change management with high trust among researchers and compliance teams.

Cross-functional collaboration scores 1–2 when R&D, regulatory and manufacturing operate in silos. Regular cross-functional meetings with shared goals emerging score 3–4. Integrated teams across discovery, clinical, CMC and regulatory affairs score 5–6.

What she has observed matches the lowest level on each.